**Q: Can someone show a before and after of a click call from Claude, old computer use tool versus `computer_toolset_20260801`?**

With `computer_20251124`, the tool is called `computer` and the action sits inside the input:

```json
{
  "type": "tool_use",
  "id": "toolu_01A9r5kQm2LxWc7vT3nZ4bJs",
  "name": "computer",
  "input": { "action": "left_click", "coordinate": [500, 300] }
}
```

With the toolset, each action is its own member tool. Its name becomes the block's `name`, and a `toolset_name` field appears:

```json
{
  "type": "tool_use",
  "id": "toolu_01A9r5kQm2LxWc7vT3nZ4bJs",
  "name": "left_click",
  "toolset_name": "computer",
  "input": { "coordinate": [500, 300] }
}
```

Route calls using `name` and `toolset_name` together. Member inputs have no `action` field anymore, while the other fields, such as `coordinate`, stay as they were.